A developer who runs a medium-effort review on Opus 5.5 or Sonnet 5.5 gets findings about cleanup and about CLAUDE.md conventions as of Claude Code 2.1.290. Those two are among the models without tuned review settings, and the change covers that group. To see a longer or shorter list than the usual limit allows, the developer gives a number or `all` to a flag that arrived earlier, in 2.1.288. That setting carries over to later reviews until `default` is passed. The flag is `--max-findings`, and the command is `/code-review`.

```
/code-review --max-findings <n>|all
```